A math department head wants the same triangle diagram on the student worksheet and in the teacher's plan, and she needs it to survive when she downloads the plan for Word. The `k12-lesson-plan-creation` skill in Anthropic's anthropics/k12-teacher-skills repository treats the two destinations differently, according to its file `rendering/claude-artifact.md`.

On a Design artboard, which is one printed page of the lesson's canvas, Claude places the figure as an `<svg>` element. A Claude Doc takes an uploaded picture rather than pasted SVG. Uploading the SVG doesn't solve the problem either, because an uploaded SVG drops out of the Doc's Word and PDF exports. Claude therefore saves a PNG for a Doc. With matplotlib, one drawing yields both files:

```python
fig.savefig("figure.svg")
fig.savefig("figure.png")
```